A growth analyst at a furniture retailer plans a weekly review: pull one rival's ads, see the best performers overall, check what's trending and track a newcomer nobody has catalogued yet. She wants to know which web-connector tools cover this.

The quickdesign skill's MCP tool table lists five tools for Spy Brands, QuickDesign's competitor ad library, that match, each at a cost of 0 and each labelled "(Phase 2)". `quickdesign_spy_get_brand` returns a single brand by id, and `quickdesign_spy_get_brand_ads` lists a brand's ads. `quickdesign_spy_best_ads` gives top performing ads across the library, while `quickdesign_spy_trending_ads` gives the trending feed. For the newcomer, `quickdesign_spy_add_brand` registers a new brand on demand. The Phase 2 label sets them apart from `quickdesign_spy_search_brands`, the one tool in the table without it.